A law student in a housing clinic has a client facing eviction and needs a first version of the answer to reason through before her supervising attorney reviews it. Her classmate in immigration needs an asylum application populated. Both ask which command to use.

One command serves both. In the `legal-clinic` plugin (Claude for Law School Clinics) in Anthropic's GitHub repository anthropics/claude-for-legal, `/draft` handles first-draft generation for all clinic documents. That scope includes form population, such as asylum applications, eviction answers and protective order petitions. It uses practice-area templates and jurisdiction-aware formatting. Form work belongs here because the older `form-generation` skill was folded into the draft skill and is now deprecated.

Each student runs the command with the relevant document type:

```
/draft [document type]
```

The full workflow is in `skills/draft/SKILL.md`. What comes back is a draft for student analysis and attorney review.